**Worked example: "How many users did we have last month?"**

This example traces a hypothetical question, asked in mid-March, through the warehouse skill skeleton that Anthropic published on June 3, 2026 in "How Anthropic enables self-service data analytics with Claude".

*Pin down the entity.* The skill's Business Context part lists "Users" among terms that must be clarified, because one identifier gives accurate counts while others inflate them. Other terms can refer to more than one entity and need the same treatment. If the question names a product, the skill notes that deprecated names may survive as frozen values in the data layer, so Claude writes with the new name and filters with the old. An unfamiliar term calls for a search of internal docs, not a guess.

*Fix the window before querying.* "Last month" means the last complete calendar month, here February, and not the trailing 30 days. Claude also settles the default timezone and whether an as-of date or trailing-N-days convention applies. Since some tables settle late, freshness is anchored on `MAX(date)` instead of "yesterday".

*Run the required semantic-layer workflow.* The semantic layer is the governed set of measures and dimensions that matches the BI tool.

1. Load it.
2. Discover measures and dimensions by keyword, and always check segments, the named canonical population filters. The skill calls hand-rolled `WHERE` clauses for these populations "the dominant wrong-answer mode", so an existing segment is used in place of a custom filter.
3. Build the spec, compile it to SQL and execute.
4. Turn to raw SQL through `references/*.md` only if discovery finds no relevant metric or the compile fails.

If a user-count measure turns up in step 2 and compiles, the fourth step never applies.